**`exit 2` in a Claude Code hook**

`exit 2` is the exit code that makes a Claude Code hook feed its failure straight back to Claude. Claude reads the failure and fixes it without being asked. A hook is an automatic check wired into a run, such as a stop hook that runs tests or a post-tool-use hook that lints and type checks. When that check fails, the hook exits with:

```
exit 2
```